**Q: Sketching a two-model design on the Claude Platform. Which model should own the main loop, the small one or the big one?**

Either can, and that choice separates the two multimodel strategies. In the advisor strategy, the smaller model owns the loop. It is called the executor, and it escalates to a frontier model on demand when it wants help. In the orchestrator strategy, ownership flips: the frontier model runs the loop and delegates the bulk work to other models.

A quick way to label any design is to ask who decides what happens next. If the smaller Claude model decides and occasionally asks upward, you have an advisor pairing. If the frontier model decides and hands work downward, you have an orchestrator.